Where an agent writes a file decides whether that file survives a mid-turn sandbox change. Self-hosted Claude Managed Agents on Kubernetes and Docker Compose stops each sandbox after about 1 hour and continues the turn in another. A report that a build step was generating when it was cut off remains in place if it sat in the working directory, `/workspace`, since files left by the interrupted tool call are retained too. The same report saved under `/tmp` is gone.